**How much slack between batch results and the follow-up?**

*We review Claude batch output by hand before resubmitting anything. Tokens last 24 hours, so we get a full day after download, correct?*

No, possibly far less. A Resumable Messages (beta) token does live 24 hours, but the count begins when that token's own response completes, not when the Message Batch ends or when you download results. A request that paused early in a long batch may therefore expire soon after the batch ends. Send tokens back in a new batch as soon as the results arrive, and do the review afterward. The deadline concerns creation only: the token has to be valid when you create the new batch, not for the whole time that batch runs.